The named agents in Claude for Legal are end-to-end workflow agents with job-style names, each run by a single command. Examples include Vendor Agreement Reviewer, DSAR Responder, Termination Reviewer and Claim Chart Builder. Vendor Agreement Reviewer, which belongs to the `commercial-legal` plugin, reviews a vendor MSA against the user's playbook and produces a redline memo. Its command is:

```
/commercial-legal:review
```